**The `betas` list for quiet-agent reminders (Python SDK)**

`betas`, an argument of `client.beta.messages.create`, carries two names in Anthropic's Python example of reminding a silent Claude agent to report progress. The first, `thinking-display-updates-2026-08-18`, covers progress updates, which are `thinking` blocks that contain text. The second, `mid-conversation-system-clear-at-2026-08-21`, covers turn-scoped system messages, which use `clear_at` and last until the next user message.

```python
response = client.beta.messages.create(
    model="claude-opus-5-6",
    max_tokens=16000,
    betas=[
        "thinking-display-updates-2026-08-18",
        "mid-conversation-system-clear-at-2026-08-21",
    ],
    tools=tools,
    messages=messages,
    thinking={"type": "adaptive", "display": "updates"},
)
```